The `improve` skill belongs to Automation Anywhere Code, a Claude marketplace plugin that the skill's description calls AA Code CE. It reviews, records and shares what the plugin has learned from the user's real work. The listing names these lessons: the errors it hit and their true causes, plus the API behaviors, node shapes and platform quirks it confirmed.